# Architecture Decision Record: Request Settings Are Fixed per Conversation

**Status:** accepted.

**Problem.** Our coding assistant on the Claude API had a router that chose model, effort and speed for each request. The prompt cache, which reprices an unchanged prefix at the cache-read rate, rarely survived it.

**Decision 1: model.** The router picks a model when a conversation starts. Caches belong to one model, so a mid-conversation switch discards the benefit. If a switch is still wanted, it happens on the first request after a compaction, never on the request that triggers the compaction.

**Decision 2: effort.** Top-level `effort` follows the same schedule, because changing it between requests has to be treated as starting the cache over. Sending the model's default explicitly is allowed, as it equals leaving the field out. A per-message effort change may be used only after confirming that both the model and the `thinking` setting we send accept it. There it keeps the cache, and anywhere else it returns a 400.

**Decision 3: other settings.** The router may not switch `speed`, set or change a structured-output format, or change a task budget mid-task. Each of these breaks the cache. Timestamps and other dynamic content stay below the cache breakpoint. Context editing remains possible, with every pass counted as a cache break.

**Decision 4: model upgrades.** Several of our helper prompts are short. The minimum cacheable prefix differs by model, so a prompt that caches today might not on the next model, and one that is too short today might begin to cache. Any model change includes a re-check of these prompts.

**Consequence.** Routing is coarser, and disruptive changes happen only between conversations or just after compaction.